Customers of a bike-repair shop chat with an assistant on `claude-opus-5-6` that keeps notes about each bike between visits. When the assistant asks to read notes for a bike that was never recorded, the developer's code sends back an empty string, which looks the same as a blank file.

Those notes run on the Claude API memory tool, where Claude requests file operations and the application's handler runs them. Reading uses the `view` command. For a file or directory that isn't there, the recommended reply is `The path {path} does not exist. Please provide a valid path.`, sent with `is_error` set to `true`:

```json
{
  "type": "tool_result",
  "tool_use_id": "toolu_01C4D5E6F7G8H9I0J1K2L3M4",
  "content": "The path /memories/bikes/trail-29.txt does not exist. Please provide a valid path.",
  "is_error": true
}
```

Different wording is allowed, since Claude reads whatever text the result contains. The first `view` of `/memories` on an empty store is a separate case and is not an error.